Halfway through a hospitality group's Centralized Management setup, the list of proposed administrators was edited. Priya, who coordinates the rollout, knows that one hotel's organization approved, but she cannot tell whether it approved the old list or the new one.

The Claude Compliance API answers this through `GET /v1/compliance/activities`. Activities of type `parent_organization_centralized_management_organization_updated` record changes to an organization's approval of its parent organization's setup. They carry an optional date-time field, `set_changed_at`, which identifies the version of the proposed administrators that the approval, withdrawal or inclusion applied to.

Priya finds the hotel's event with `action` set to `approved` and reads `set_changed_at` to see which version it covered. The field is absent for reminders, so an event that only records administrators being reminded to approve has no version to read. Any script she uses must accept a missing or null value.